A freight broker deals with a warehouse that still accepts delivery paperwork only on its old document machine over a phone line. The broker's programmer wants to transmit the forms from their booking software through Zoom Phone, and he assumes that every path begins with `/phone`.

One of the two relevant paths does not. Under the Fax tag of the Zoom Phone API, uploading and sending are separate operations:

```
POST /fax/files             UploadFaxFiles   (Upload fax file)
POST /phone/fax/documents   SendEFax         (Send fax)
```

The upload path, `/fax/files`, has no `/phone` prefix, while the send path, `/phone/fax/documents`, has it. These paths come from the Phone reference file in the partner-built Zoom plugin (anthropics/knowledge-work-plugins), which generates its methods and paths from the official Zoom API Hub `paths` object. That file is meant for endpoint discovery and advises checking the API Hub operation page for exact scopes.